`betas=["compact-2026-01-12"]` is one of two arguments that replace `compaction_control` on `client.beta.messages.tool_runner()` in the `anthropic` Python SDK 1.x. The other is `context_management`, whose `edits` list contains an edit of type `compact_20260112`. Together they request server-side compaction, a beta feature. The client-side compaction that `compaction_control` configured in 0.x was removed, along with the argument.

```python
runner = client.beta.messages.tool_runner(
    ...,
    betas=["compact-2026-01-12"],
    context_management={"edits": [{"type": "compact_20260112", "trigger": {"type": "input_tokens", "value": 100_000}}]},
)
```